**Q: I'm sending Claude several PDFs in one request with citations on. How do I tell which file a given citation belongs to?**

Two fields in each citation answer that. `document_index` identifies which document was cited when you've provided more than one. `document_title` contains the title you assigned to that document, which is the value of the `title` field in its document block. A PDF sent with `"title": "earth.pdf"` and `"citations": { "enabled": True }` produces citations whose `document_title` is `earth.pdf`. In practice, `document_index` tells your code which of the supplied documents the passage came from, while `document_title` gives you the name to show users beside the cited text.